**All my gateway pods are Ready, so the fault in our Claude Enterprise MCP tunnel must be the MCP server itself. Agreed?**

There is a step in between. After the tunnel client's connection to Anthropic, and before the proxy's routing to your MCP server, check the TLS handshake between Anthropic and the proxy. When it fails, the proxy logs `tls handshake failed` or `refused inner TLS handshake`.

On Helm, read the last 15 minutes of the proxy's log and look for either message:

```bash
kubectl -n mcp-tunnel logs -l app.kubernetes.io/component=gateway -c mcp-proxy --prefix --tail=-1 --since=15m
```

Replace `mcp-tunnel` with your install name if it differs. On Docker Compose, the equivalent is `docker compose logs --since 15m mcp-proxy`. Routing to your server is the third check, once the handshake is cleared.